The Origin plugin, found in the Claude marketplace, lets users question Claude in plain English about AI agent activity on their endpoints. Its listing gives four kinds of question: which agents are running, who is using them, which prompts are being issued, and what files the agents are touching.